**Q: We have a monorepo, and some packages carry their own `.claude/skills` folder. Will a Claude Managed Agents agent ever notice those?**

Possibly, but not at startup. When a Claude Managed Agents (beta) session mounts a GitHub repository, only the `.claude/skills` directory at the repository root is announced to the agent as the session begins. A `.claude/skills` directory somewhere else, such as inside a package subdirectory, is left out of that announcement. Those skills can still surface later, when the agent reads files under that part of the tree. For a skill the agent should know about from the beginning, place it at `.claude/skills/<skill-name>/SKILL.md` in the root.